**Q: After updating Claude Code, some plugins listed in `enabledPlugins` aren't showing up by themselves anymore. Did something change, and how do I get them back?**

Claude Code 2.1.349 made two changes here, each with its own fix.

Interactive sessions stopped loading uninstalled plugins from a project's `enabledPlugins` when that project's `extraKnownMarketplaces` are set up. Install those plugins, or run:

```
/reload-plugins
```

Startup also stopped downloading a plugin from your own `enabledPlugins` in two cases: when only the project declares the plugin's marketplace, or when the project sets custom environment variables. For those, run:

```
claude plugin install
```

The first change concerns the project's list of enabled plugins, and the second concerns your personal list.